# Decision Guide: Filling In the `model` Block of `anthropic_beta_agent`

In the Anthropic Terraform provider, `anthropic_beta_agent` defines a Claude Managed Agents agent, and its `model` block has one required field and three optional ones.

**Which model powers the agent?** Put it in `id`, the required field. `claude-opus-5-5` is one example value.

**How hard should Claude work on each inference call?** Choose among `low`, `medium`, `high`, `xhigh` and `max` and write the choice as a nested block under `effort`. To accept the per-model default, leave `effort` out when creating the agent. Leaving it out of a later update keeps the stored value, except when the model `id` changes.

**Is faster output worth a higher price?** Setting `speed` to `"fast"` gives significantly faster output token generation at premium pricing, while `"standard"` is the default. Because not all models support `fast`, an unsupported pairing is rejected at create time. Removing `speed` later does not reset it: the current value stays until the model `id` changes.

**Should inference use a particular region?** If so, set `inference_geo`. Otherwise requests fall through to the workspace's `default_inference_geo`. Keep the field in the configuration for as long as it is wanted, since updates replace `model` whole and an omitted `inference_geo` is cleared.

The provider documentation's example answers these questions with Opus 5.5, high effort, standard speed and no region, alongside its tools and multiagent orchestration settings:

```terraform
model = {
  id     = "claude-opus-5-5"
  effort = { high = {} }
  speed  = "standard"
}
tools      = [{ agent_toolset_20260401 = {} }]
multiagent = { multiagent_20261001 = { workflows = { enabled = {} } } }
```